`path_prefix` and `depth` apply to the Claude Managed Agents request that lists memories, the path-addressed text documents in a memory store (beta):

```
GET /v1/memory_stores/{memory_store_id}/memories
```

They work the same way under the `managed-agents-2026-04-01` beta header as under `agent-memory-2026-07-22`, and in both cases results arrive in a stable order that the server defines. Send one header or the other: combining them returns a `400` error on the Claude API, Claude Platform on AWS and Claude Models on Google Cloud (Anthropic managed). Amazon Bedrock uses `managed-agents-2026-04-01` alone.